**Q: My setup notes say to run `/design-login` before `/design-sync`, but Claude Code doesn't have that command anymore. Is my install broken?**

Your install is probably fine and the notes are out of date. Claude Code v2.1.349 removed `/design-login`, along with `/design consent` and `/design revoke`, because standalone Claude Design at claude.ai/design has closed. `/design-sync`, the skill that publishes a repo's React design system to claude.ai, doesn't need those three commands any longer, so on v2.1.349 or later you can skip the login step. On an earlier version the old step can still matter: run `/design-login` if `/design-sync` asks you for it.